Asking in natural language who owns a service or what it depends on is one use described for a plugin in the Claude marketplace. Analyzing scorecards and service health is another. Both capabilities are claimed in the listing for Port IO, the plugin that brings Port's software catalog and context lake to Claude. The listing names three subjects for natural-language queries: services, dependencies and ownership.